A record that an organization doesn't process protected health information (PHI) blocks HIPAA readiness on the Claude API. Anthropic adds this record when a company makes that confirmation in order to get Enterprise Frontier Safeguards (EFS) for the organization. With the record in place, neither setup path works: not the Claude Console with the standard Business Associate Agreement (BAA), and not a negotiated BAA. The Console hides the **HIPAA compliance** card, and PHI workloads need a separate organization.